**Is there a Claude plugin that helps with adding Runway's generation features to an app?**

Yes. Runway Dev is a plugin listed in the Claude marketplace on claude.com, and its job includes giving guidance on integration work with Runway. That guidance covers three kinds of generated media: video, image and audio. It addresses two routes for building the integration, the Runway API itself and Runway's official SDKs, so it is relevant whether a developer works with the API or with one of those SDKs. Someone who wants an application to produce video, pictures or sound through Runway can look for the plugin under the name Runway Dev in the Claude marketplace.